**Q: Updates to a Claude Managed Agents `multiagent` block mostly leave unsent things alone. Which cases overwrite what's stored?**

Two cases replace stored data in an update that keeps the `multiagent_20261001` type (Managed Agents beta; the type isn't available on Amazon Bedrock).

First, a `predefined_agents` list isn't merged. The list you send replaces the stored one, so include every agent you want to keep:

```json
{
  "multiagent": {
    "type": "multiagent_20261001",
    "subagents": {
      "type": "enabled",
      "predefined_agents": [
        { "type": "agent", "id": "agent_01J8XkN5uT3vHpLqRfWdY2" },
        { "type": "agent", "id": "agent_01HqR2k7vXbZ9mNpL3wYcT" }
      ]
    }
  }
}
```

Second, a setting sent with a `type` different from the stored one replaces that whole setting, and the fields you leave out of it take their defaults. A field or setting sent as `null` also resets to its default. In every case, each object in the update needs its `type`.